An instructor preparing a workshop on hosted AI agents plans to hand a different tutorial to each group of students. He wonders whether he must first assemble a package list and collect every secret for each group's machine.

For the Claude Managed Agents cookbooks, kept in the `managed_agents` directory of anthropics/claude-cookbooks on GitHub, the notebooks handle that setup themselves. Each notebook installs its own dependencies and prompts for any credentials it needs. Claude Managed Agents is Anthropic's hosted runtime for stateful, tool-using agents, and these notebooks teach it end to end.

The instructor still has to make sure the credentials exist. `ANTHROPIC_API_KEY` should be set in the environment before starting. A few tutorials need more, such as `GITHUB_TOKEN` for `CMA_use_skills_from_a_repo.ipynb` and `MONGO_URI` for `CMA_with_mongodb_atlas.ipynb`.